The workplace technology manager at a design agency wants to hear from staff about their use of Claude before renewing the budget. Her usual method is to email a link to a form and then chase replies for two weeks.

Claude Enterprise has Surveys for this. Surveys are short questions that an admin creates in Analytics, and members answer them inside Claude itself. The manager writes her questions in Analytics, for example "What do you use Claude for most?", and the designers respond within Claude, with no separate form to send around. The answers put members' own words beside the usage and spend figures elsewhere in Analytics. In an organization on usage-based billing, the Owner and Primary Owner roles have access to all analytics, and Surveys sit alongside the dashboard, spend report, smart reports, and Analytics chat.